**The Pledge and Standards in the claude-code-playground Code of Conduct**

The GitHub repository anthropics/claude-code-playground collects Claude Code setups, skills and demos and is maintained by the Anthropic DevRel team. Its CODE_OF_CONDUCT.md file is a Contributor Covenant Code of Conduct, adapted from version 2.1 of the Contributor Covenant. The part that sets consequences, called the Community Impact Guidelines, was inspired by Mozilla's code of conduct enforcement ladder.

The document opens with a pledge made by members, contributors and leaders. They commit to making participation "a harassment-free experience for everyone," regardless of age, body size, visible or invisible disability, ethnicity, sex characteristics, gender identity and expression, level of experience, education, socio-economic status, nationality, personal appearance, race, caste, color, religion, or sexual identity and orientation. They also pledge to act and interact in ways that contribute to an open, welcoming, diverse, inclusive and healthy community.

Two lists of examples follow the pledge. The first describes behavior that contributes to a positive environment: showing empathy and kindness toward other people; respecting differing opinions, viewpoints and experiences; giving constructive feedback and accepting it gracefully; accepting responsibility for mistakes, apologizing to those affected and learning from the experience; and focusing on what is best for the overall community, not just for individuals.

The second list describes unacceptable behavior. It names sexualized language or imagery and sexual attention or advances of any kind; trolling, insulting or derogatory comments, and personal or political attacks; harassment, whether public or private; and publishing others' private information, such as a physical or email address, without their explicit permission. A final, broader item covers other conduct that could reasonably be considered inappropriate in a professional setting.